`max_tokens`, `stop_sequence`, and `tool_use` are three values that the `stop_reason` field of a Claude Messages API response can take, and each needs its own branch in your code. With `max_tokens`, the output was cut off at the limit set in the request. With `stop_sequence`, Claude reached one of the custom stop strings you supplied. With `tool_use`, Claude is calling a tool and your application has to run it. A request that enables Resumable Messages (beta) follows that feature's own steps for `max_tokens` and `tool_use`.